Thirty turns into a cached session, an application registers one extra search tool, and the next Claude API request reads nothing from the prompt cache. The whole cache was invalidated because tool definitions are the very first thing rendered, at position 0, and a change there affects everything that follows. Dropping or reordering a tool does equal damage. So does moving the session to another model, since each cache is scoped to the model that wrote it. Both the `tools` list and the `model` value should be fixed at the start and kept until the conversation ends.